**Per-role tool scoping in the Managed Agents coordinator pattern**

Per-role tool scoping means giving each subagent in a Claude Managed Agents (beta) multiagent team only the tools its job requires. A specialist scoped this way stays away from sources it shouldn't draw on. The Claude Cookbook's sales-proposal example shows the effect with its pricing modeler: that subagent has just the rules file, `pricing_rules.md`, and the seat count, so a competitor's list price on the web is out of its reach. Web search goes to the researcher subagent instead.